**Where an exception from a client tool goes**

Your `get_weather` function calls an upstream service, the service answers HTTP 500, and the function raises. In the Claude Messages API that error message is sent back to Claude in the same kind of block a successful result would use:

```json
{"role": "user", "content": [{"type": "tool_result", "tool_use_id": "toolu_01A09q90qw90lq917835lq9", "content": "ConnectionError: the weather service API is not available (HTTP 500)", "is_error": true}]}
```

Here the text of the exception fills `content`, and `tool_use_id` points at the `tool_use` block in which Claude requested the call. What labels the result as an execution error is the extra field `is_error`, set to `true`.